**Which cloud resources must a team bring?**

A team that has a storage bucket ready but no encryption key of its own can still go ahead, because a Claude Platform workspace without a customer-managed key falls back to a key that Anthropic manages. The reverse does not work: having a key but no bucket leaves a requirement unmet. This pairing of a required customer bucket and an optional customer key describes Enterprise Frontier Safeguards (EFS), which is in beta.